An internal dashboard that lists what Claude Haiku 5.5 can do, and where its limits lie, does not have to be filled in by hand from a specifications table. Claude Platform lets software ask for those details directly. To query limits and capabilities for `claude-haiku-5-5` from code, the developer who builds that dashboard uses the Models API.